Copying pages 1-5 of `input.pdf` into `pages1-5.pdf`, or joining `file1.pdf` and `file2.pdf` into `merged.pdf`, can each be done with a single shell command. Both commands use the `--pages` option, and the joining command adds `--empty` in front of it. The tool is qpdf, as shown in the `pdf` skill of the research-agent demo in anthropics/claude-agent-sdk-demos.

```bash
qpdf input.pdf --pages . 1-5 -- pages1-5.pdf
qpdf --empty --pages file1.pdf file2.pdf -- merged.pdf
```